The `anthropic` Python package is what the Claude Cookbook recipe "Building evals" (March 3, 2024) installs before running its eval code. The setup imports the `Anthropic` class, creates a client with no arguments, and stores the name of the model being evaluated, `claude-opus-4-8`, in a constant called `MODEL_NAME`:

```python
%pip install anthropic
from anthropic import Anthropic
client = Anthropic()
MODEL_NAME = "claude-opus-4-8"
```